**Q: Someone on my team said Managed Agents can't be used from the C# SDK and that we'd need another language for it. True?**

That's mistaken. The official Anthropic C# SDK supports Managed Agents, so a .NET team can work with the feature from C#. The condition to keep in mind is its status: Managed Agents support is in beta. It's one of several capabilities of the C# SDK, next to tool use through the Messages API (with the beta `BetaToolRunner` for automatic tool loops) and Microsoft.Extensions.AI `IChatClient` integration with function invocation. Plan around the beta label, but Managed Agents alone is no reason to switch languages.